# Timeline of a speaker-view session in the browser

This sequence traces a Zoom Video SDK app through the patterns in the custom video guide of the partner-built Zoom plugin for Claude.

**Before coding.** The developer picks Web, the browser-based option among five platforms. The others are Linux (headless bots, raw media capture/injection), iOS (iPhone/iPad), Android and Desktop. Web links to `video-sdk/SKILL.md` and Linux to `video-sdk/linux/linux.md`; the remaining three have no linked guide.

**Startup.** The app imports `ZoomVideo` from `@zoom/videosdk` and calls `ZoomVideo.createClient()`. It awaits `client.init('en-US', 'CDN')`, then `client.join(topic, signature, userName, password)`.

**Media on.** `client.getMediaStream()` returns the stream, on which the app calls `startVideo()` and `startAudio()`.

**The active speaker changes.** A listener registered with `client.on('active-speaker', ...)` checks for `payload.userId` and, if it is present, hands it to `setActiveSpeaker` on the guide's `SpeakerView` object. That person is drawn large at high quality:

```javascript
stream.renderVideo(
  this.mainVideo,
  userId,
  1280, 720, 0, 0, 4  // High quality
);
```

Everyone else appears in a strip of 160x90 thumbnails at lower quality 1.

**The same speaker is reported again.** `setActiveSpeaker` finds that the ID matches the current speaker and returns without rendering.

**The user clicks mute.** The handler reads `stream.isAudioMuted()` and calls `muteAudio()`, or `unmuteAudio()` if audio was already muted.

**The user turns the camera off and on.** While `stream.isCapturingVideo()` is true, the toggle calls `stopVideo()`. On the next click it calls `startVideo()` and then `renderVideo()` to draw the local picture again.